**`client.beta.messages.create`**

`client.beta.messages.create` is the Anthropic Python SDK method for sending a Messages request that uses beta features. The call takes a `betas` argument that names the betas to enable, in addition to the usual arguments such as `model`, `max_tokens` and `messages`. A request that needs no betas goes through `client.messages.create` instead.

```python
client = anthropic.Anthropic()
r = client.beta.messages.create(
    model=model,
    max_tokens=4096,
    messages=messages,
    betas=betas,
)
```